**Q: Our deploy script asks for a value beginning with `tnl_` plus a domain. Where do those come from, and do they apply if we federate?**

Both are on the tunnel's detail page in the Claude Console, and every MCP tunnel deployment needs them, with or without programmatic access (the Workload Identity Federation option). The `tnl_...` value is the tunnel ID. The domain is the automatically assigned tunnel domain, which looks like `abcd1234.tunnel.anthropic.com`. That domain is used in two places: as the `tunnel_domain` setting of the proxy in your tunnel stack, and in the SAN (subject alternative name) of the server certificate. Any further inputs depend on your credential mode. MCP tunnels on Claude Platform are in research preview.